Every cURL call in a wedding-planning startup's setup script repeats the same four `-H` lines. Last week someone edited one copy and overlooked the others, and the script has grown hard to read.

For raw HTTP calls to Claude Managed Agents (beta), bash can hold the four headers in a single array, defined once and expanded in each call as `"${HEADERS[@]}"`:

```bash
export ANTHROPIC_API_KEY="your-api-key"

HEADERS=(
  -H "Content-Type: application/json"
  -H "x-api-key: $ANTHROPIC_API_KEY"
  -H "anthropic-version: 2026-10-21"
  -H "anthropic-beta: managed-agents-2026-04-01"
)

curl -X POST https://api.anthropic.com/v1/sessions \
  "${HEADERS[@]}" \
  -d '{
    "agent": { "type": "agent", "id": "agent_abc123", "version": 1 },
    "environment_id": "env_abc123",
    "async_tools": { "type": "enabled" }
  }'
```

That call starts a session for an agent and an environment that were created earlier. The script's calls to `/v1/environments` and `/v1/agents` use the same `"${HEADERS[@]}"` line, so the content type, key, version and beta header each appear in one place.